**How long a 10,000-file import takes**

Uploading 10,000 documents one request at a time needs about 20 minutes at minimum, because file-related calls to the Claude API are held to roughly 500 each minute. If that pace is too slow for a migration or a recurring import, the way to get more throughput is to contact Anthropic's sales team at sales@anthropic.com and request an increase to the Files API rate limit.